Someone preparing an experiment or a rollout in LaunchDarkly can get Claude's help deciding which metric fits, having that metric created, and getting the `track()` call added to their code. Help with all three steps comes from the metrics skills, which are part of the LaunchDarkly plugin listed in the Claude plugin marketplace.